A property manager keeps leases, inspection reports and invoices spread across many folders on her computer. She would like help with a batch of leases, and she wonders which of her files a document tool would read and where the finished versions would end up.

With Nutrient DWS, the local Claude Desktop extension for document processing with Nutrient, the user chooses the input location. The extension reads files from a sandbox directory, which is a folder that the user selects. When processing is done, it writes the results back to local output paths, so the finished documents are saved as files on the same computer.

In practice, she selects a folder as the sandbox directory and puts the leases in it. Nutrient DWS reads them from there, and she collects the processed documents from the local output paths.